After turning on prompt caching for a gym-membership support bot, a developer reruns her tests once and sees a few more failures. She is about to switch it off, assuming that reusing the repeated prompt prefix on the Claude API hurt accuracy.

She should first measure how much identical runs vary. Anthropic compared cached and uncached runs of Claude Sonnet 5 at default effort on tau2-bench retail, three runs each over all 114 tasks. The pass rate was 79.2% without caching and 76.0% with it, and every cached run scored at or below every uncached one. Yet the difference was under 4 tasks, while identical cached runs ranged from 85 to 93 passes across days. The accuracy change was therefore too small to measure at that sample size, whereas cost per task fell 72%. Repeating her cached setup several times will show her own spread.